# Questions about token cost in Claude Agent SDK agents

**My agent only lists directories and reads files. Is there a cheaper setting?**
Set `effort`, the option that governs how much reasoning Claude applies, to `"low"`. For routine work of that kind it cuts token usage and cost. Support for the effort parameter varies by model. You can set it for the session in the top-level `query()` options, or override it for one subagent with the `effort` field on `AgentDefinition`.

**Do subagents help the main agent's context?**
Yes. A subagent hands back its final response and nothing else. If it searches many files to answer one question, the main agent gains the short answer instead of the whole search transcript.

**Should a subagent receive every tool?**
No. Each tool definition uses context space, so restrict the subagent to the minimum it needs through the `tools` field on `AgentDefinition`.

**Why does `usage` look too small once I delegate work?**
That field on the result message counts the main agent loop only. Token and cost accounting for the whole tree of agents is in `modelUsage` in TypeScript and `model_usage` in Python.

**Can I read costs when a run fails?**
Usually. All result subtypes include `total_cost_usd`, `usage`, `num_turns` and `session_id`. After a session crash there may be no result, or an `error_during_execution` result whose cost fields may be zeroed. Python code should also confirm that `total_cost_usd`, `usage` and `model_usage` are not `None` before reading them.